A weekly report can only say what changed if it has an earlier reading to compare with. For that reason, a scheduled growth briefing in Anthropic's Small Business plugin looks back at the previous run, reports against it, and then moves the baseline ahead for the following week. This rolling comparison belongs to the marketing-monday skill, which merges growth numbers, customer sentiment and competitor moves into a single brief for the owner.